**Decision guide: does the LOIS connector for Claude suit the job?**

Filevine's legal AI assistant is called LOIS, and its connector is listed in the Claude marketplace (claude.com/marketplace/plugins/lois), where it can be added to Claude. The cases below show how the connector's properties decide whether it fits a given job.

**The job involves editing something in Filevine.** The connector is the wrong instrument. It is read only and cannot change anything in Filevine, so any edit has to be made some other way.

**The job concerns a matter the user cannot open in Filevine.** The connector will not help. It operates as the signed-in user, and its reach ends where that user's Filevine access ends. Adding the connector to Claude does not extend access to further matters or documents.

**The job is a question about documents in one matter the user can already access.** This is the intended use. The answer is drawn from that matter's documents and arrives inside Claude, provided the user has a Filevine account with the LOIS product.

**The job is to identify the connector's tools.** There are two, named `ask_lois` and `handshake`.

In practice, three checks settle the decision for a user who holds the required account: whether the need is an answer and not a change, whether it concerns the documents of one matter, and whether the signed-in user can already access that matter in Filevine.